**Can every Enterprise organization manage Claude Tag bundles fully through the API?**

*We're on Claude Enterprise and our organization stores its data outside the US. I'm planning to script our bundles, credentials and domain entries. Will all of it work for us?*

Don't assume so. The Claude Tag API is in beta and available to organizations on a Claude Enterprise plan, but some of those organizations can't make every bundle change with it. Two examples are organizations that store their data outside the US, like yours, and organizations that use customer-managed encryption keys. Those are examples rather than a complete list.

Ask your Anthropic account team which changes your organization can make, ideally before you build automation for creating bundles, adding credentials, allowing or blocking domains, or attaching bundles to Slack channels.